The Managed Agents MCP server quickstart (`managed-agents/mcp-server-typescript` in Anthropic's claude-quickstarts) is registered with Claude Code over stdio, the transport in which the client spawns the server as a subprocess. One command does it:

```bash
claude mcp add managed-agents -- bun --env-file="$PWD/.env" run "$PWD/src/server.ts"
```

The server is added under the name `managed-agents`, and Bun runs `src/server.ts` with the `.env` file from the current directory.